The brand-guidelines skill lives at `skills/brand-guidelines/SKILL.md` in Anthropic's GitHub repository anthropics/skills and carries the title "Anthropic Brand Styling". A skill is a folder of instructions, scripts and resources that Claude loads dynamically for a specialized task. This one applies Anthropic's official brand colors and typography to any sort of artifact that may benefit from Anthropic's look-and-feel. Its description says to use it "when brand colors or style guidelines, visual formatting, or company design standards apply."